An e-discovery coordinator hears that his company will object to a subpoena and asks whether he can shelve the collection work.

Probably not, going by the subpoena-triage skill in the litigation-legal plugin of Anthropic's claude-for-legal repository, which observes that a company often produces some of what is requested even when objecting. For that reason it has Claude build a compliance plan.

The plan covers the scope of likely production after objections, the custodians to search (names and systems), and the date range. It sets out a review protocol stating who reviews for privilege: the company's own team, outside counsel or contract reviewers. It gives the production format, per the subpoena or a negotiated protocol, such as TIFF plus load file, native or PDF. It also lists privilege log requirements, meaning the format and fields.